**I'm adding my MCP server to an agent in Claude Managed Agents. I figured the auth token goes right beside the server URL, but what's the field called?**

The declaration takes no authentication. In the Managed Agents beta (`anthropic-beta: managed-agents-2026-04-01`), credentials go in a vault, which holds the credentials for the MCP server URL and is attached by the session through `vault_ids`.

On the agent, the server is declared in `mcp_servers`, a top-level array in the body of `POST /v1/agents`. An entry gives a `type` of `url`, a `name` and the server's `url`, as in this fragment of the body:

```json
"mcp_servers": [
  { "type": "url", "name": "my-tools", "url": "https://my-mcp-server.example.com/sse" }
]
```